**Q: First time recording a skill in Cowork on my Mac. What do I need to set up beforehand?**

Start by updating to the latest version of Claude for Mac. The first time you record, Claude asks for two macOS permissions, and you should grant both:

- **Accessibility**, which is used for mouse and keyboard tracking.
- **Screen recording**, which lets Claude see your screen.

macOS may ask you to restart Claude at this point. Before you begin, also close any files, apps, or conversations you don't want captured, because everything on screen is recorded. Recording a skill, where Claude builds a skill from watching you do a task, is available in Cowork in Claude for Mac on the Pro, Max, Ultra, and Team plans.